`/model` lets you put consecutive Claude Code background sessions on different models from agent view, the research-preview screen opened with `claude agents`. Entering these four lines one at a time in the dispatch input starts a `refactor auth` session on Opus and a `run the test suite` session on Sonnet:

```text
/model opus
refactor auth
/model sonnet
run the test suite
```

Outside agent view, `--model` passed with `claude --bg` overrides the model for a single session started from the shell.